An organization that has consented to Claude's Microsoft 365 connector for its work or school accounts may still want to stop staff from granting other apps access to Microsoft 365 data on their own. A Microsoft Entra Global Administrator can do that by opening Entra ID, then Enterprise apps, then Consent and permissions, then User consent settings. The option to pick there is "Do not allow user consent".